A maintainer juggling many Model Context Protocol proposals (SEPs) needs to see which are drafts and which are in review without reading every markdown file. Scanning a pull request list or using GitHub's search and filters answers that quickly when each PR carries a status label. That is why SEP-1850, the PR-Based SEP Workflow of 2025-11-20, added PR labels next to the canonical status field in the file. The proposal reached Final status and does not reflect protocol changes made since.